All items are fetched when a memory store listing in the public beta Anthropic Terraform provider has no cap, and a cap of 0 has the same effect as leaving it out. To limit how many stores the `anthropic_beta_bedrock_memory_stores` data source fetches, give a number to its optional argument `max_items`.

```hcl
# Fetches all items
data "anthropic_beta_bedrock_memory_stores" "uncapped" {
  max_items = 0
}

# Fetches at most 50 items
data "anthropic_beta_bedrock_memory_stores" "capped" {
  max_items = 50
}
```